**Reusing an existing agent inside a background run**

You have already created a specialist agent in Claude Managed Agents and want workflow runs, the background programs that coordinate many agents, to be able to call on it. If no agents are named, the workflow defines every worker itself as an inline agent. Naming the specialist with an entry such as `{"type": "agent", "id": "agent_01Lm4cV8yQ2tNs7XbKdR5h"}` makes it available alone or alongside inline ones. The place for that entry is `workflows.predefined_agents`, limit 20. The separate `subagents.predefined_agents` list, with its own limit of 20, is for subagents. The feature is in beta, and its `multiagent_20261001` type is unavailable on Amazon Bedrock.